Planning conversations with Claude leave a wedding photographer with follow-ups: confirm a venue time, send a gallery link, order prints. He would like to keep those to-dos somewhere that lasts and manage them from Claude.

The Craft plugin on the Claude Marketplace includes task management, and its listing says the persistent workspace it gives Claude can be used to "track to-dos". Four of its tools are named for tasks:

```
tasks_get
tasks_add
tasks_update
tasks_delete
```

Each name pairs the prefix `tasks` with a verb: get, add, update or delete. For the photographer's list, those verbs correspond to looking at his follow-ups, putting in a new one, changing one when a venue time shifts, and removing one he no longer needs. The four task tools sit among the 24 tools that Craft lists, alongside tools for blocks, collections, documents and folders.